# Reasoning effort in the Claude Agent SDK

The Claude Agent SDK, available for Python and TypeScript, runs Claude Code's agent loop inside an application. One of its controls is `effort`, which sets how much reasoning Claude applies. The option is a trade made within each response: more depth costs more latency and more tokens, while lower levels spend fewer tokens per turn and bring the cost down. Support depends on the model, since not every model accepts the effort parameter.

Five levels exist:

| Level | Reasoning | Typical work |
| :- | :- | :- |
| `"low"` | Minimal, with fast responses | File lookups, listing directories |
| `"medium"` | Balanced | Routine edits, standard tasks |
| `"high"` | Thorough analysis | Refactors, debugging |
| `"xhigh"` | Extended depth | Coding and agentic tasks, on the models that support this level |
| `"max"` | Maximum depth | Multi-step problems requiring deep analysis |

The level can be given in two places. A value in the top-level `query()` options applies to the session. A subagent, which is an agent that the main agent spawns, can carry its own value in the `effort` field on `AgentDefinition`, and that value overrides the session's. When `effort` is left unset, Claude Code resolves the level itself.

Whether the application can read Claude's thinking is controlled by a different field. Extended thinking produces `thinking` blocks in the output, and the `display` field on `ThinkingConfig` decides whether the application receives the text of those blocks. Both the Python SDK and the TypeScript SDK have that field.